**When a spend summary shows an automatic raise**

An automatic raise shows up in a Claude API spend summary row only if the row's `source` has type `user`, meaning that the effective limit is the member's own per-user limit, and that limit actually has such a raise. With any other `source`, or with a per-user limit lacking a raise, the value is `null`. The raise belongs to the limit named by `spend_limit_id` and is reported in the `auto_raise` field (type `SpendLimitAutoRaise`) of the `SpendSummary` object.